**Q: What does the results file look like in cwc-long-running-agents, and who makes it?**

You create it in your own project. Under the Default-FAIL contract in anthropics/cwc-long-running-agents, the rule that every criterion begins as failing, each feature is a row in a file called `test-results.json`. It starts in this form:

```json
{ "feature-1": { "passes": false }, "feature-2": { "passes": false } }
```

Every `passes` value begins as `false`, and a `PreToolUse` hook blocks the agent from writing to the results file until it has opened evidence with the Read tool. Before relying on the hooks, point `RESULTS_FILE` at your project's actual results file.